A variant can vanish from an eval report without any error message. Imagine running a baseline and a rewritten prompt, saving the second run in a folder called `new-prompt`, and finding that the header counts only one variant. The claude-api skill's full report viewer ignored the folder because of its name. Giving it an accepted name and running the builder again restores it; the accepted names are `baseline` and `v<N>`.